Hiroshi finished a small weather server last weekend and wants to ask it questions in plain language from his terminal. So far he has no way to see whether its functions are visible to an AI model at all.

The Kotlin tutorial client for the Model Context Protocol (MCP) gives him that view. An MCP server offers tools, and a client connects to the server and lets Claude request them. He launches the client with his server's path:

```bash
java -jar build/libs/kotlin-mcp-client-0.1.0-all.jar .../samples/weather-stdio-server/build/libs/weather-stdio-server-0.1.0-all.jar
```

Three things happen in order. The client first connects to the specified server, then lists the tools that are available, and finally opens an interactive chat session. In that session Hiroshi types queries, watches the tool executions appear in the output, and reads the responses from Claude.